A single config value, the Claude Mythos version, feeds three parts of a wind-farm monitoring tool: direct requests on Amazon Bedrock, an agent on Amazon Bedrock, and a batch of summaries sent through bedrock-runtime. The developer wants all three to control how many tokens Claude spends, which is the job of the effort parameter.

The Mythos versions listed for effort change from route to route:

| Route | Mythos models listed for effort |
| --- | --- |
| Amazon Bedrock, Messages API | Claude Mythos 5.1, Claude Mythos 5 |
| Amazon Bedrock, Managed Agents | Claude Mythos 5.2, Claude Mythos 5.1 |
| Amazon Bedrock (bedrock-runtime), Messages API | Claude Mythos 5.2, Claude Mythos 5.1 |

Claude Mythos 5.1 is the only version common to all three, so it is the one shared value that works. The two Messages API parts set `output_config.effort`, and the agent sets `effort` on its model object or in a session's model override.